Managed Agents skills, the reusable files that give a Claude agent domain expertise, are in beta and use the beta header `managed-agents-2026-04-01`. The feature is offered on the Claude API, Amazon Bedrock, Claude Platform on AWS, and Claude Models on Google Cloud (Anthropic managed). It is not eligible for zero data retention (ZDR), with one exception: self-hosted Managed Agents under Legacy ZDR. Sessions are stateful resources, and their transcripts persist until you delete them.